The launch checklist for a photo organizing product covers testing, pricing and screenshots for the store listing. Its headline feature lets Claude take over the mouse and keyboard to sort albums, and it is set to switch on silently at first launch.

One item is missing. Developers who enable Claude Platform's computer use tool in their own products should first inform end users of the relevant risks and obtain their consent. The feature should stay off until the customer has agreed.

An onboarding screen can handle both parts. It can explain that Claude will see screenshots and control the mouse and keyboard, that computer use has risks distinct from standard API features, and that these risks grow when the internet is involved. It can also mention prompt injection, where instructions on webpages or in images might override intended instructions or cause mistakes.